Leila is generating file-like names for hundreds of recipe notes from a restaurant group's spreadsheet, and some names contain accents, stray dots and double slashes. She needs the naming rules before she writes them into Terraform.

Each note will be an `anthropic_beta_memory` resource of the Anthropic Terraform provider, and its `path` argument, such as `/projects/foo/notes.md`, places it inside a memory store. Paths are case-sensitive, so `/Notes.md` and `/notes.md` differ. A path starts with `/` and has 1 to 20 segments. No segment may be empty, which rules out double slashes, and none may be `.` or `..`. Control characters, format characters, and the line and paragraph separators U+2028 and U+2029 are not allowed. The whole path must be in Unicode Normalization Form C, which matters for her accented names, and at most 1,024 bytes long.